**Q: We planned to run Claude Opus 5.6 in Microsoft Foundry as a US Data Zone deployment. I thought every Claude model there could run on Azure infrastructure. Right?**

Not this one. Foundry has two hosting options, Hosted on Azure and Hosted on Anthropic, and Claude Opus 5.6 (`claude-opus-5-6`) is offered only as Hosted on Anthropic. That option supports the Global Standard deployment type alone. US Data Zone Standard, which keeps inference within the United States, is available for deployments hosted on Azure.

If Azure hosting or a US Data Zone deployment is what you need, pick a different model, one that is hosted on Azure. Some Opus, Sonnet, and Haiku models are. If you stay with Claude Opus 5.6, it carries a data retention requirement that you should check before deploying.